Aisha is prototyping a tool that helps a small law office work through its inbox. She has a tiny agent running, but she is guessing at how a whole application should be arranged and keeps restructuring her folders.

She can look at the `claude-agent-sdk-demos` repository on GitHub, at github.com/anthropics/claude-agent-sdk-demos. It holds applications built with the Claude Agent SDK, spanning from an email client to a multi-agent research system. The way to choose is by shape: clone the demo that most resembles the thing being built. For an inbox tool, the email client is the closest match, while someone coordinating several agents on research would pick the multi-agent system. These applications are demos for local development, and Aisha should treat the clone accordingly.